The Claude Academy connector's interactive card, which displays an Academy item inside a Claude conversation, can run most exercises when Claude is used in a recent version of the desktop app or of Chrome on a computer. Text typed into an exercise clears when the user changes lessons or closes the card. If an exercise can't run, the card links to it on academy.claude.com. Watching videos, taking quizzes and quick checks, and reading members-only lessons all happen outside the card.